A virtual assistant does the daily housekeeping in a client's Reply.io account: leaving notes, reassigning people, blocking unwanted recipients, sorting the inbox, closing to-dos and tending mailboxes. She wants to know whether these small chores can be done from Claude.

Reply.io MCP for Claude, the plugin that connects a Reply.io account to Claude, lists tools named for each chore. For notes on accounts and contacts there are `reply_add_account_note` and `reply_add_contact_note`, and for reassigning a contact there is `reply_change_contact_owner`. Blocking is covered at two levels, with `reply_blacklist_contact` for a contact and `reply_add_blacklist_domains` for domains. Inbox sorting has `reply_change_inbox_category`, and tasks have `reply_complete_task`. Two tools concern mailboxes: `reply_bulk_tag_email_accounts` and `reply_connect_email_account_warmup`. After she signs in with her Reply account, Claude works with the same data that account already has access to.